Creating or updating many ClickUp tasks at once from Claude calls for a bulk tool: `clickup_create_bulk_tasks` for new tasks and `clickup_update_bulk_tasks` for changes. When only one task is involved, the matching tools are `clickup_create_task` and `clickup_update_task`, with `clickup_get_task` for fetching it. These five task tools are part of the ClickUp connector listed in the Claude marketplace on claude.com.